Claude Code's `/security-review` command, which analyzes a codebase for vulnerabilities on demand, can be customized for specific needs. Its configuration options are documented in the GitHub repository `anthropics/claude-code-security-review`, found at https://github.com/anthropics/claude-code-security-review. That repository also holds the installation and configuration instructions for the GitHub action that reviews pull requests automatically.